Gaps in a legal team's playbook get filled by asking the team. Suppose a SaaS review raises the question of whether a vendor may retain anonymized derivatives, or how long an auto-renewal notice window can be, and `~/.claude/plugins/config/claude-for-legal/commercial-legal/CLAUDE.md` doesn't address it. Claude's instructions are to say the playbook doesn't cover the term, ask "What's your team's position?", add the answer to that file and continue. This procedure comes from the saas-msa-review skill in Anthropic's commercial-legal plugin.